**Handover note: maintaining our agent's memory store**

You are taking over the Claude Managed Agents memory store that our agent uses to keep notes between sessions. Each note is a memory (`mem_...`), and its past states are memory versions (`memver_...`). The feature is in public beta. Raw requests need the `agent-memory-2026-07-22` beta header, and adding `managed-agents-2026-04-01` alongside it causes a 400. The Python SDK handles the header itself.

**Seeing what is stored.** `GET /v1/memory_stores/{memory_store_id}/memories` lists the notes, and `GET /v1/memory_stores/{memory_store_id}/memory_versions` lists their history. A single note is addressed with `POST /v1/memory_stores/{memory_store_id}/memories/{memory_id}`.

**Removing an outdated note.** Deletion works by memory ID, not by path:

```python
client.beta.memory_stores.memories.delete(mem.id, memory_store_id=store.id)
```

The agent may be writing while you work. When you want to remove a note only if it still matches what you reviewed, add `expected_content_sha256` with the hash from your read, which makes the delete conditional.

**Dealing with content that must be scrubbed.** If a token ever lands in a note, delete the note and redact every affected version. Redaction is the tool for leaked secrets, and also for PII and user-deletion requests:

```python
client.beta.memory_stores.memory_versions.redact(version_id, memory_store_id=store.id)
```

Over HTTP, the equivalent is `POST /v1/memory_stores/{memory_store_id}/memory_versions/{version_id}/redact`. Tokens should be kept in vault `environment_variable` credentials, never in memories.

**Retiring the store.** Create the replacement with `POST /v1/memory_stores`, then send `POST /v1/memory_stores/{memory_store_id}/archive` for the old one. There is no unarchive. Sessions that already have it attached continue, but new memory writes are rejected and new sessions cannot attach it. You can still read and delete its memories, redact past versions and delete the store.